**Error codes added in Anthropic Python SDK 2.19.0**

Version 2.19.0 (2026-12-09) of the Anthropic Python SDK introduced these errors:

- `compliance_api_in_use` was added for updates to compliance settings.
- `baa_confirmation_required` was added to workspace create and workspace update.
- `inference_geo_required` was added to messages.
- `linked_billing_required` was added as a new error code.
- `media_download_failed` and `media_processing_failed` were added as a pair.

The release also included error codes for limits on JSON values and on document text.